**A stock follow-up that builds on earlier reasoning**

Imagine a shop owner who asks an inventory agent about stock and then sends a follow-up that depends on how the agent worked through the first request. The agent can have its previous reasoning available on that later turn. On the Claude API, this comes from combining tool calls with thinking and keeping the thinking across turns. Two cautions apply. Claude models differ in which earlier thinking blocks they retain, and thinking block clearing, which removes blocks from earlier turns, makes Claude lose that reasoning.